**`systemctl start claude-runner` fails at `mkdir` the second time. Can I just delete the directory?**

Only in one case. The example `claude-runner.service` unit for a Claude Code self-hosted runner using the Agent Proxy (public beta) runs three steps before starting:

```ini
ExecStartPre=+/usr/sbin/nft list chain inet claude_runner runner
ExecStartPre=+/usr/bin/test -s /etc/claude/environment-secret
ExecStartPre=+/usr/bin/mkdir /var/lib/claude-runner-started
```

The unit is meant to start once, and a second start fails at the `mkdir` line. The secret has to be in place before the first start. If that first start failed before any session ran, fix the cause, remove `/var/lib/claude-runner-started`, and start the unit again. In every other case, replace the VM.